# Command reference: session controls in Claude Code 2.1.347

These entries describe how commands that steer or end a session behave as of version 2.1.347 of Claude Code, Anthropic's agentic coding tool.

**`/effort`**
Sets the effort level. On Bedrock, Google Cloud and the Claude apps gateway, the release improved it so that, with newer models, a change of effort keeps the prompt cache. Anthropic's changelog entry does not name the models.

**`ultrathink`**
Improved on the same three platforms in the same change. With newer models, its turn runs at the xhigh effort level.

**`/remote-control <message>`**
Does two things: it turns Remote Control on, and it sends the message to Claude.

**`/remote-control off`**
Now turns Remote Control off.

**`/rename`**
Names the session. Use it for that purpose, since text typed after `/remote-control` goes to Claude as a message.

**`/logout` and `claude auth logout`**
Sign you out and, since this release, ask MCP servers (outside servers that provide tools) to revoke recently used logins where possible. With some servers you are also signed out on your other computers. Both commands gained a warning that names the MCP server logins that could not be revoked.

A short sequence shows the Remote Control commands together, with a placeholder for the message:

```
/remote-control <message>
/rename
/remote-control off
```